Most of the giant tool outputs in Marcus's transcript archive arrive shortened but readable. One message, from a session that processed huge build logs, arrives with no content at all, and he wants to know what sets it apart.

Marcus reads sessions with the Compliance API endpoint `GET /v1/compliance/apps/sessions/local/{local_session_id}/messages`. The endpoint shortens long content block by block and sets `truncated` to true on a block it shortened. The empty message is a different case. Its `provenance`, the field that describes where a turn's content came from, is:

```json
{"type": "content_unavailable", "reason": "oversize"}
```

The reason `oversize` means the message exceeds the server's per-message size bound even after per-block truncation, so its `content` array is empty. Marcus should handle two cases in his archive: blocks flagged `truncated`, which still carry content, and whole messages reported as `oversize`, which carry none.